**Should `ANTHROPIC_AUTH_TOKEN` go in our shared `.env` file for the Linked billing project? What even goes in it?**

Its value is the access token of your operator service account, the identity that sends billed requests in Linked billing (beta on the Claude API). The cURL samples that call the Claude API read the token from that variable.

Keep it out of any shared environment. Set `ANTHROPIC_AUTH_TOKEN` only where those cURL requests run. SDK and CLI code authenticates with the service account's federation settings instead, and `ANTHROPIC_AUTH_TOKEN` takes priority over federation if it's present, as does `ANTHROPIC_API_KEY`. A shared file that reaches SDK or CLI processes would override the federation setup they're meant to use.